The escalation-flagger skill belongs to the commercial-legal plugin, also called the Commercial Counsel Plugin, in Anthropic's GitHub repository anthropics/claude-for-legal. Given a contract issue, it consults the team's written escalation matrix (the table of who may approve what), works out the right approver, and drafts the message that asks that person for approval. Its stated aim is that the lawyer isn't writing "hey do you have a sec" messages at 5pm.